Tested against a dozen colleagues, a car-rental company's spend checker looked complete. It now has to cover every branch employee with a Claude Enterprise seat, and it still reads only the first response from each call.

Results from the Spend Limits API and from the Usage and Cost Analytics API arrive in pages linked by an opaque cursor, a marker the caller uses without interpreting it. One response is therefore not proof that everyone has been seen. To cover the whole organization, the job should do two things on both APIs: set `limit` explicitly, and continue through every page.

In Python SDK terms, that means something like `limit=1000` on `client.beta.organization.analytics.cost.list` and `limit=100` on `client.beta.organization.spend_limits.effective.list`. The Enterprise Admin API key needs `read:analytics` for the former and `read:spend_limits` for the latter. Claude Platform (Claude Console) organizations cannot use the Spend Limits API.